**Q: I've been running the MCP Inspector on a Linux box with no keyring, so my tokens went into `secrets.json`. I just installed gnome-keyring. Do I have to type everything in again?**

No. Once libsecret is installed or a Secret Service is running, the MCP Inspector's next start selects the OS keychain and moves the contents of the file store (by default `~/.mcp-inspector/secrets.json`) into it. If the keychain already holds a value for an entry, the keychain's value wins over the file's.

The Inspector deletes the secrets file only after every entry is accounted for. If the file is encrypted and can't be decrypted, for example because the key was changed or lost, the Inspector leaves it in place.